Mei has just moved from a support role into a junior database job, and her team runs on Cosmos DB. She is not writing code yet. She needs to understand how the system works, follow a tutorial, learn how it is configured, and find out what Microsoft recommends.

The `microsoft-docs` skill, one of three skills in the Microsoft Docs plugin for Claude, is made for this kind of reading. It guides documentation lookups in four areas: concepts, tutorials, configuration and best practices. Those four match Mei's list, and the material comes from the official documentation on learn.microsoft.com, to which the plugin connects Claude directly.

A concept question makes a natural first step. Mei can ask Claude "How does Cosmos DB partitioning work?", and the plugin's listing says Claude will search the official docs automatically.